**Reference: The nine tools of the Guardz plugin for Claude**

The Guardz plugin in the Claude marketplace makes clients' Guardz security data available in Claude. With it, a user can review security posture, search and investigate incidents and issues, and explore enrolled devices and affected users across a portfolio of clients. A tool is a named operation that a plugin provides, and this plugin provides nine. Every name begins with `guardz_`, followed by a verb.

| Verb in the name | Tools | Count |
|---|---|---|
| search | `guardz_search_incidents`, `guardz_search_issues`, `guardz_search_tenants` | 3 |
| explain | `guardz_explain_incident`, `guardz_explain_issue` | 2 |
| find | `guardz_find_identities`, `guardz_find_tenant` | 2 |
| list | `guardz_list_devices` | 1 |
| report | `guardz_report_missing_capability` | 1 |

The same names can be sorted by the noun that follows the verb. Incidents appear twice, in a search tool and an explain tool, and issues follow the same pattern. That pairing mirrors the plugin's stated ability to search and investigate both incidents and issues. Tenants also appear twice, in `guardz_find_tenant` and `guardz_search_tenants`. Devices, identities and a missing capability each appear in one name.

Exact spelling depends on singular and plural forms. All three search tools end in a plural noun, while both explain tools end in a singular one. The find tools are split: `guardz_find_identities` is plural and `guardz_find_tenant` is singular.